Priya leads a backend team and wants Claude to follow database conventions only when it works on database code. A colleague suggests a file next to the code, another suggests something kept centrally, and she assumes one of them must be wrong.

Both work in Claude Code. A per-directory `CLAUDE.md` (an instruction file placed in a subdirectory) and a path-scoped rule (an instruction file under `.claude/rules/` tied to a `paths:` glob) each aim instructions at part of the repository tree.

They differ in two ways: where the file lives and when it loads. The `CLAUDE.md` sits inside the directory with its code and loads at launch when Claude starts there, or otherwise on demand. The rule sits in the central `.claude/` at the repository root and loads on demand, for example when Claude reads or edits a file matching the glob. Priya can decide by those two differences.